Junior colleagues keep asking Hamid, a bookkeeper, how he reconciles a bank statement, and he decides to turn the answer into a LinkedIn post that strangers could follow at their own desks. He worries about skipping a step or staying too abstract. The LinkedIn Posts Skills - Automations.app plugin, listed on the Claude marketplace, includes a skill for this purpose named `linkedin-educational-howto-post`. Its listing says the skill drafts a practical LinkedIn educational post that teaches one professional task. Two qualities are specified for the draft: accurate steps and a reproducible example, meaning one that a reader can repeat. Reconciling a statement is a single task, so it fits the skill's scope. The steps address Hamid's first worry, and the repeatable example addresses his second.